**Fetching the rest of a long usage report**

A data engineer named Tomás loads Claude token usage into a warehouse each night. To avoid missing rows, he has been slicing the month into tiny date ranges and stitching the results together. The Claude API's beta endpoint `GET /v1/organizations/analytics/usage` has pagination for this: every combination of the requested dimensions is returned across pages. He takes the `next_page` field from a response and sends it as the optional `page` query parameter on the next request:

```
GET /v1/organizations/analytics/usage?starting_at=2026-03-01T00:00:00Z&group_by[]=actor&page=<next_page value>
```

The value is an opaque cursor, not a page number, so Tomás passes it back unchanged, and `has_more` tells him whether more pages remain. His key needs the `read:analytics` scope, or he can use an Admin API key. Requests from organizations with HIPAA readiness enabled return a 400 error.